**Converting an existing Python call so that refusals get retried**

An app already sends messages to Claude, and its developer now wants the API itself to try a second model whenever a safety classifier declines. In the Python SDK the request needs three things: it goes through `client.beta.messages.create`, it carries a `fallbacks` value, and it passes `betas=["server-side-fallback-2026-07-01"]`. The beta applies per request, so later calls need it as much as the first one does. The feature enabled this way is server-side fallback, in beta and available only on the Messages API.